Keeping a customer's in-house Claude requests apart from the requests of the people they serve takes two routes on Claude Platform. Downstream traffic goes through the workspace without Enterprise Frontier Safeguards (EFS), with all downstream customers counted as a single customer without EFS. Internal traffic goes through a workspace where EFS is on. Each route has its own user profile, with the internal one set up by the onboarding steps solely for that use, so the platform holds two user profiles and notes which is which.